# Troubleshooting: 400 Errors After Upgrading a Claude API Integration

**Symptom.** Requests that worked on an earlier Claude model come back with a 400 error after you switch to a newer one. Two thinking-related causes are worth checking.

## Cause 1: the request still sets a thinking budget

Extended thinking is the older thinking configuration, and `budget_tokens` is its parameter. Claude 4.7 and later models answer with a 400 error when a request includes it. The spelling depends on the SDK language, so a text search for the snake_case form can miss it:

| SDK language | Identifier to search for |
| --- | --- |
| Java, PHP | `budgetTokens` |
| C#, Go | `BudgetTokens` |

**Fix.** Drop the budget and switch from extended thinking to adaptive thinking, the configuration to use on Claude 4.6 and later models. The effort setting then controls how deeply Claude thinks.

## Cause 2: the conversation history was changed

Thinking blocks are the parts of an assistant turn that carry Claude's thinking. On Claude models with preserved thinking, three operations invalidate every thinking block that comes after the change, and the request can fail with a 400:

- editing an earlier message
- rebuilding the system prompt or the tools
- summarizing earlier turns in place

**Fix.** Stop rewriting what was already sent. On models with preserved thinking, mid-conversation system messages and server-side context management replace these edits.

## Telling the two apart

Look at the request configuration first. If the budget parameter is present and the model is Claude 4.7 or later, that alone explains the error. If it is absent and the model has preserved thinking, compare the messages, system prompt and tools against those in the previous request to find what your code altered.